**Version requirements for `excludeDynamicSections`**

`excludeDynamicSections` is the Claude Agent SDK option that moves per-user context out of the `claude_code` preset's system prompt so that sessions can share a prompt cache entry. It has a minimum SDK version in each language. In TypeScript it requires `@anthropic-ai/claude-agent-sdk` v0.2.98 or later. In Python, where the key is written `exclude_dynamic_sections`, it requires `claude-agent-sdk` v0.1.58 or later.